**What a support team should learn first**

A developer preparing help material for customers should cover what those customers actually see. That list has three items, namely an approval page, spend caps, and emails, and knowing them is the basis for giving support when the app uses Linked billing in Claude Platform OAuth. Such material may need revisiting, because Claude Platform OAuth is a Beta Service whose behavior can change; it also might not be suitable for use in production.